**Someone signed in to my app with Claude last week. How can I check today that their access hasn't ended?**

Refresh their tokens. With signing in with Claude, a Beta Service, you refresh whenever your app needs a current ID token, and checking for ended access is one such case. Send a token request to `https://auth.claude.com/v1/oauth/token` with `grant_type` set to `refresh_token`, plus your `refresh_token`. You have a refresh token only if the sign-in included the `offline_access` scope.

Sign-in has its own refresh rules. They replace the refresh rules in the Claude Platform pages "OAuth endpoints and parameters" and "Refresh the OAuth tokens", which cover billing connections only, so don't apply those rules to a sign-in.